**Three strands of the "Claude for Investing Teams" webinar compared**

Anthropic's on-demand webinar "Claude for Investing Teams" is made for investment professionals at private-markets firms. Its content can be sorted into three strands, each of which answers a different question.

| Strand | Question it answers | What the webinar offers |
|---|---|---|
| Workflows | How does Claude handle the daily work? | A live walkthrough of deal screening, diligence, portfolio monitoring and reporting |
| Consistency | How does a team get uniform results? | Instruction on encoding screening criteria and memo formats once |
| Adoption | How is Claude rolled out? | Best practices from real firms such as Apollo |

The workflow strand is the one defined by tools. Its demonstrations use Claude Cowork together with the Office Agents for Excel, PowerPoint, Word and Outlook.

The consistency strand concerns a team's own standards. Two things are encoded, the criteria by which the team screens deals and the formats of its memos. The encoding is done a single time, and the stated purpose is that the whole team gets the same output.

The adoption strand rests on the experience of firms. Anthropic says that the webinar includes real demos and best practices on how to roll Claude out to investment teams, and it names Apollo as an example of the firms behind them. Victoria Yeow, Private Equity Principal at Apollo, is one of the three featured speakers.